To learn why a runner in a Claude Code self-hosted environment (public beta, Team and Enterprise plans) exited at startup, read its standard output and standard error, the container logs on your platform, or its log file. A timestamp and `[self-hosted-runner]` open most of the lines. One form of failure message, the line starting with `error:`, is written before the log file is opened. It shows up in the terminal or container logs and not in the file set with `--log-file`.